**We run a tabletop with one breach scenario and only the security team in the room. Does that match what Anthropic recommends?**

It falls short on both counts. Anthropic recommends a tabletop exercise with five incidents in the same week, an idea from an earlier guide that it repeated in "Seven security projects for defenders to start now" (December 18, 2026) as still the right exercise. The practice session should involve the key incident response personnel and include legal, communications, and the executives who would have to make the hard calls. Anthropic also says to add a scenario in which a key supplier or your identity provider is the one compromised. CISA's tabletop packages and NIST SP 800-61 Rev. 3 are named as good places to start.